# Five mistaken assumptions about contributing to the Anthropic Terraform provider

REVIEW.md in anthropics/terraform-provider-anthropic corrects each of these.

**"A validator is always the right place for an error moved from apply to plan."** The error may fire only on a plan that would send the failing request. Terraform also validates under `plan -generate-config-out` and `plan -destroy`, and for imported resources whose block omits the argument or nested block, and values can be unknown at plan time. Keeping these working can require `ModifyPlan`, where the planned action is known.

**"Upgrading state from the latest schema version is enough."** A state migration needs an upgrader from every earlier `Version`, and each stored value must arrive meaning the same thing, neither dropped nor reinterpreted.

**"A correct migration is invisible to users."** After any `Version` bump, `terraform state show` fails until the first apply, and an older provider cannot read state written by the new one. Those effects are allowed, as are configuration edits by users.

**"`Sensitive` keeps a secret out of state."** It only hides the value in plan output, and Terraform still stores it. Credentials must stay out of the state file and saved plans, so hand-written code adding one uses a `<name>_wo` attribute with `WriteOnly` set and a `<name>_wo_version` sibling that says when to resend it.

**"CI's `breaking-changes` job sees everything."** It is blind to API traffic (`Configure`, `Create`, `Read`, `Update`, `Delete`, `ImportState`, plus the models' `json` tags and marshalling) and to regular expressions, custom validators and semantic equality whose limits never appear in an error message. It also misses `RequiresReplaceIf` and `ModifyPlan` conditions tied to particular values or one field changing alone, contents of files the provider reads, state upgraders, import parsing, sensitivity and version gates. Most review effort belongs there.